**What happens when the same connector is blocked twice**

A script that manages connectors for a Claude Enterprise organization might block a directory connector that was blocked earlier. The second call alters nothing in the block: the response carries the block that already existed, untouched. That block is a Connector Request Block, which keeps members from asking for the connector. This handling of repeated calls is how the Set Connector Request Block endpoint of the Claude API behaves. It sits in the beta Connectors API and requires the header `anthropic-beta: ce-connectors-2026-09-16`.